What the Compliance API reads depends on the kind of Claude organization. Its basic job is reading activity records. In Claude Enterprise, it reads chats and files as well. The feature is turned on once for a parent organization and then applies to every linked organization. In a Claude Console organization, a Console Admin API key can read activity records through the Compliance API if the key was created after the API was turned on.